**Walkthrough: A Finance Month at Mercado Libre with Claude Cowork**

Finance was the first non-engineering team at Mercado Libre to take up Claude, and within a month most of it was working in Claude Cowork. Anthropic's customer case study describes how several parts of the team's monthly cycle changed.

1. **Checking the numbers before month end.** The monthly financial close used to be something finance waited for. With Cowork, the team can preview the close on demand. Shifts such as rising costs come to light sooner, and the team reacts faster.

2. **Closing the books.** The case study reports that Cowork cut the length of the monthly close by a third and improved internal reporting.

3. **Explaining the results.** When results move, Claude writes the first draft of the explanation, which it can do because it is grounded in Mercado Libre's business context. The draft is not the final word: the business and finance teams validate it.

4. **Presenting.** Shared skills let the team generate branded presentations in minutes. The same work previously took several people hours a week.

Maria Pia Garcia, Strategic Transformation Director at Mercado Libre, described the broader change in these words: "I'd almost say we no longer use spreadsheets—everything's automated, and we have dashboards built on Claude all over the place. Now we're redesigning core processes from scratch, AI-first—things people always dreamed of but thought were impossible."